A site reliability engineer is writing the start-up script for the small server that will hand agent sessions out to containers. He needs the package list, the variables and the launch command.

The orchestrator of the anthropics/claude-quickstarts Daytona demo is `daytona_webhook.py`, a FastAPI app that creates one Daytona sandbox per session. From the `daytona` directory:

```sh
pip install fastapi uvicorn daytona-sdk standardwebhooks 'anthropic>=2.0.0,<3'

export DAYTONA_API_KEY=... DAYTONA_API_URL=...
export ANTHROPIC_ENVIRONMENT_ID=env_... ANTHROPIC_ENVIRONMENT_KEY=sk-ant-oat...
export ANTHROPIC_WEBHOOK_SECRET=placeholder    # until you register the webhook

uvicorn daytona_webhook:app --host 0.0.0.0 --port 8080
```

The `standardwebhooks` package is there because it backs `client.beta.webhooks.unwrap()`, the call that verifies incoming deliveries. Only this host needs it, so he can leave it out of anything installed in the sandboxes.